**Delete connection**, found under **Danger zone** after clicking "Manage SSO", removes an organization's single sign-on (SSO) connection and has an immediate consequence for users: it signs out everyone whose email address is on the organization's verified domains, meaning the domains it has proved it owns. Those people get back in with an email login link. This applies to Claude Team plans, Enterprise plans and Claude Console organizations, and the action is irreversible.